A self-hosted Claude Managed Agents server takes its configuration from two places. Settings come from a single YAML file, and credentials come from the server's environment. The environment can supply a credential in two ways: through an environment variable, or through the identity that your cloud provider attaches to the host where the server runs. Credentials are never written into the YAML settings file.